**We deploy everything through Kustomize. Can I pair that with the setup token option for a Claude Enterprise MCP tunnel?**

Kustomize works, but not with a setup token. Both Kustomize and `kubectl apply` require the **Your own server certificate** option, in which you create a dedicated certificate authority and you issue and renew the proxy's server certificate.

With that option configured in `values.yaml`, render the chart to `rendered.yaml` with `helm template` and review it. Apply the file through Kustomize or directly, then check the rollout:

```bash
kubectl apply -f rendered.yaml
kubectl -n mcp-tunnel rollout status deployment/mcp-tunnel
```

This route replaces `helm install` and Argo CD.